**Why a private CA can stop working in Claude tab sessions**

A private CA that worked before can fail in Claude tab sessions of Claude Desktop on 3P (third-party inference) once an administrator supplies an incomplete certificate file on macOS. In those sessions the agent (the Claude Code engine) uses the supplied file instead of the app's CA list. A single PEM file therefore has to carry every needed private CA's root certificate, optionally with intermediates alongside their roots, at a path readable by all users and changeable by administrators only. This is the file set through `NODE_EXTRA_CA_CERTS`, supported from Claude Desktop 4.16336.0.